Resource control policies can stop principals from outside an AWS organization from assuming roles, and that restriction is one possible reason an AWS account gets “Couldn’t verify access” while you link it in Claude Platform's Verification Portal. It comes into play after you've retried and found that none of the likely causes listed under the message matches your case. At that point, put the question to your AWS admins: does such a policy block outside principals from assuming roles?